**What can I actually type after `/claude-api latency-optimize`? Does it need special arguments?**

Plain words work. `/claude-api latency-optimize` is a workflow for cutting the time per completed task in code that calls the Claude API, and it reads whatever follows the subcommand as your request. You can run it bare, name an idea such as "try caching and a smaller model", ask a question like "is fast mode worth it for us?", or set a target such as "p90 under 10 s". It also handles "just list the levers" or "links are all I need", and it can search unattended within a budget you name. You can move between these in the middle of a conversation, and it picks the lightest response that serves the request.